# How to fit Claude Code to your terminal

These five commands adjust how Claude Code looks and takes input. Type each one at the start of its own message, since Claude Code recognizes a command only in that position.

1. **Prepare the terminal with `/terminal-setup`.** The effect depends on the terminal. VS Code, Cursor, Devin Desktop, Alacritty and Zed get a Shift+Enter keybinding for newlines. Apple Terminal has its audible bell turned off instead. iTerm2 has clipboard access turned on so that `/copy` works.

2. **Pick a renderer with `/tui`.** Running it with no argument prints the active terminal UI renderer. To switch to the flicker-free alt-screen renderer, run:

   ```
   /tui fullscreen
   ```

   Claude Code sets the renderer and relaunches into it. `/tui default` selects the classic renderer, and `/tui classic` does the same on v2.1.327 or later.

3. **Choose colors with `/theme`.** The `auto` option matches your terminal's light or dark background. The other choices are light and dark variants, colorblind-accessible (daltonized) themes, ANSI themes that use the terminal's own color palette, and any custom themes from `~/.claude/themes/` or plugins. Select **New custom theme…** to create your own.

4. **Configure the status line with `/statusline`.** Describe what you want after the command name, or run it without arguments to auto-configure the status line from your shell prompt.

5. **Turn on dictation with `/voice`.** The syntax is `/voice [hold|tap|off]`. The command toggles voice dictation or enables it in a specific mode, and it requires a Claude.ai account.